**Managing context size on a server-held conversation**

Clearing tool uses with `clear_tool_uses_20250919` earns a 400 once `thread` (message threads, beta) is on a Claude Messages API request. So does a thinking edit whose `keep` is absent or isn't `"all"`, and threshold compaction that has `instructions` or leaves `pause_after_compaction` at its `false` default. What passes is `clear_thinking_20251015` with `keep: "all"`, plus `compact_20260112` with `pause_after_compaction` `true` and `instructions` omitted. That compaction form is offered on the Claude API, Claude in Microsoft Foundry, and Claude Platform on AWS.